**Q: "Core" sounds like a stripped-down build with little more than `query()`. If I move to `@anthropic-ai/claude-agent-sdk/core`, do I lose custom tools and types?**

No. The `/core` entry of the TypeScript Agent SDK, intended for apps that bundle the SDK with their own dependencies, exports these functions just as the root entry does:

- `query()`
- `startup()`
- `tool()`
- `createSdkMcpServer()`
- `resolveSettings()`
- `matchDeniedModels()`

It also exports the functions that rename, tag, archive and delete sessions, along with the `AbortError` class, the runtime constants and every type.

`/core` requires Agent SDK v0.3.282 or later, and its types require TypeScript 5.0 or later. Some exports are excluded, such as the `getSessionMessages()` function and the `InMemorySessionStore` class, which you get from the root entry.